**`PropagationContext` and `Inject` in C# Claude API calls made without the SDK**

`PropagationContext` packages the active span's context, `Activity.Current?.Context ?? default`, together with `Baggage.Current`. Passed to `TraceContextPropagator.Inject`, it is written into the headers of `request` by the final lambda argument. This connects Claude API spans to your OpenTelemetry traces when C# code calls the API over raw HTTP or through another client rather than the Anthropic C# SDK.

```csharp
new TraceContextPropagator().Inject(
    new PropagationContext(Activity.Current?.Context ?? default, Baggage.Current),
    request,
    (carrier, key, value) => carrier.Headers.Add(key, value));
```